**If a request carries both an API key and a bearer token, the token takes priority, right?**

*I assumed the customer's OAuth token would override our key on Claude API calls under Linked billing.*

It's the reverse. Some clients can put both credentials on one request: your API key and the access token that bills only one linked customer. In that case the key wins, and the Claude API authenticates with it, so the call isn't restricted to that customer. The Models endpoints are the exception: there, a request with both credentials can be refused.

For raw HTTP, send the customer's token as a bearer token in the `Authorization` header and omit `x-api-key`. Also unset `ANTHROPIC_API_KEY` in processes that use customer tokens. This describes Linked billing in the Claude Platform OAuth beta.